**"Upgrading from research preview": the symptoms it resolves**

"Upgrading from research preview" is the procedure for two MCP tunnel symptoms in Claude Enterprise. One is a tunnel page in claude.ai that has no **Connect tokens** section, which marks the tunnel as coming from the research preview. The other is the setup error `this release runs chart 2.x, and this is chart 3.x` when your goal is Helm chart 3, identified by `tunnel` in the chart address. That second case also requires a new `values.yaml`.